**Q: Can a round of eval tuning on a Claude app be wasted purely by how much I changed in it?**

Yes, in both directions. One is untracked bundling: several unrelated edits go into a single round, so a gain can't be credited to any one of them, and after a drop you can't tell which to revert. The other is a change too small to see. The noise floor is how much the score wobbles by chance, and an edit whose best possible gain falls inside it gets kept or reverted largely by luck. A series of those burns full eval passes and teaches nothing. A useful round in a hill-climbing loop tests one hypothesis with a change large enough to clear the noise.